# Worked example: a floor schematic in Claude for Manufacturing

The floor schematic is a component defined in the artifact style guide of the Claude for Manufacturing plugin. It redraws the plant's floor as one inline SVG, built in code with the numbers baked in. The detailed rules and states are kept in the daily-production-report skill, in `reference/floor-schematic.md`. The guide's sample is for a plant called Fairview:

```html
<figure class="floor">
  <div class="floor-scroll"><svg viewBox="0 0 1600 1000" role="img" aria-label="Fairview floor view">…</svg></div>
  <figcaption>Full view · good at or above 75%, poor below 60% (defaults, not confirmed for this plant) · State as of the last export, Aug 31, 2026 23:00. Not live. Positions are approximate.</figcaption>
</figure>
```

**The frame.** The `viewBox` is taken from the layout's `Aspect`; here it is `0 0 1600 1000`. The SVG is set to `width: 100%` inside an `overflow-x: auto` wrapper.

**The zones.** Each zone is a `--paper-raised` rectangle or an outline polygon with a `--line` stroke, and its name is written in `--text-sm` with the colour `--ink`.

**The machines.** A machine is a box filled with the soft token of its state and stroked with the strong one, drawn from `--good`, `--warn` and `--critical`. Three cases look different: No data, OEE N/A and mapping not confirmed use `--paper` with a dashed `--line` stroke.

**The labels.** Beside its name and figures, every box prints a state word: `OK`, `WATCH`, `POOR`, `DOWN`, `NO DATA`, `OEE N/A` or `UNCONFIRMED`. The text is in `--font-mono` and never smaller than `--text-xs`, so colour is never the only signal.

**The caption.** It names the density mode ("Full view" in the sample) and the active OEE cutoffs (75% and 60%, marked as unconfirmed defaults). It also carries the two notices about the last export not being live and positions being approximate.